**Are the limits on Chat in Claude Desktop on 3P just hidden buttons, or real enforcement? And do they cover plugins too?**

They're enforced. Claude Desktop on third-party (3P) applies Chat's restrictions to Claude itself, not only in the UI. Those restrictions include no code execution on the host, no folder grants, no auto mode, and no launching of Code sessions or background agent tasks. Folder grants, for example, are refused even when requested through internal interfaces.

Plugins are the exception to keep in mind. Some of the restrictions don't apply to a plugin that the conversation loads, because that plugin's hooks and mods run on the device as the user. Don't assume that every limit on Claude in Chat also bounds a loaded plugin.